Prompt caching in the Claude API works as a prefix match. The prefix is the rendered prompt read from its beginning onward, and a cached portion can be reused only while that leading content stays the same. A change anywhere in the prefix invalidates the cache for everything that comes after the change. This is the one invariant from which the rest of caching design follows, so code that builds prompts should be designed around it.